**Letting model-written code call authenticated MCP servers without secrets**

Code that a model writes can use authenticated Model Context Protocol (MCP) servers without ever seeing a secret. The script invokes only typed functions generated from tool schemas, such as an example `ticketing_createIssue` that takes a `title`, an optional `body` and a `priority`. Authentication is attached later by the host, at the point where it passes the call on to the server, so API keys and tokens remain host-side. Keeping credentials away from generated code is one of the security considerations of MCP programmatic tool calling (code mode).